**Treating 504 and 529 differently from a plain 500**

Server-side failures from the Claude API can be handled as one group or with two statuses singled out. For the group, use `InternalServerError` in Ruby or `InternalServerException` in Java and PHP. To single out a 504, add `GatewayTimeoutError` (Ruby) or `GatewayTimeoutException` (Java, PHP); for a 529, add `OverloadedError` or `OverloadedException`. Since the group class includes both statuses, place the specific handlers ahead of it.

```ruby
begin
  # Claude API call
rescue Anthropic::Errors::OverloadedError => e
  # 529
rescue Anthropic::Errors::InternalServerError => e
  # 500, 504 and other 5xx
end
```